**Setting `max_buffer_size` in `ClaudeAgentOptions`**

`max_buffer_size` sets how long one message from Claude Code may be in the Python Claude Agent SDK. Raising it above the 1,048,576-character default stops the `CLIJSONDecodeError` that reports an exceeded buffer:

```python
options = ClaudeAgentOptions(max_buffer_size=64 * 1024 * 1024)
```

This value covers a screenshot, and it covers a Read of a whole PDF up to the Read tool's 20 MB limit. It isn't sufficient for every case: if the error returns, as it can on an Edit of a very large file, set a higher value.